**I've used Claude on paid plans for a long time, and my understanding is that everyone lives with the five-hour window. Is any account exempt?**

Yes: verified Ultra accounts don't have a five-hour limit. That limit is the session cap on paid Claude plans, which controls how much you can use Claude in a five-hour period beginning with your first message. The exemption has two conditions, since the account must be on the Ultra plan and must be verified. It concerns the five-hour limit specifically. Weekly limits, the other type of usage limit on paid Claude plans, are a distinct mechanism that resets once every week at a fixed time assigned to your account.